`programs.efs` (`Programs.Efs` in C# and Go), the user profile field checked when ending Enterprise Frontier Safeguards (EFS) on Claude Platform, can keep or regain its value after a platform removes its eligibility mark. This happens when Anthropic also approved the customer's own application. Removing the platform's mark leaves that approval standing, so moving the customer's traffic off EFS is what ends EFS through the platform.